**Release status and governing terms for Enterprise Frontier Safeguards**

*Legal is asking two things about Claude's Enterprise Frontier Safeguards. I told them it's generally available; was that right? And which agreement covers it?*

You'll want to correct the first point: Enterprise Frontier Safeguards (EFS) is in beta. On the second, EFS is available under your company's agreement with Anthropic. Examples of such agreements are the Internal use only terms, the Commercial Terms of Service (https://www.anthropic.com/legal/commercial-terms), and the Service Specific Terms (https://www.anthropic.com/legal/service-specific-terms). Point your legal team to the agreement your company has with Anthropic, and make sure they know the feature's beta status.